Forcing a tool call, as code written for Claude Opus 5, 4.8, 4.7, 4.6, 4.5, 4.1 or Claude Sonnet 5 may do, stops working on Claude Opus 5.6. The request fails with status 400 and the text `tool_choice: type "tool" and "any" are not supported for this model.`, and a call to the token counting endpoint fails too. To find the affected code, search for types `any` and `tool` in `tool_choice`, which appears as `toolChoice` in Java and PHP and as `ToolChoice` in C# and Go.